Maintenance requests, rent history and lease documents all work in the tenant portal that a property management startup built with Claude Opus 4.6. When landlords see the demo, though, they say it resembles every other machine-made site they have clicked through.

This gap between function and appearance is a known pattern. Claude Opus 4.5 and Claude Opus 4.6 build complex, real-world web applications with strong frontend design. Given no design guidance, however, models can fall back on generic patterns, and users have a name for the result: the "AI slop" aesthetic. The startup's prompt described features only and said nothing about appearance.

The remedy is design direction in the system prompt. Anthropic offers a sample snippet, wrapped in `<frontend_aesthetics>` tags, that names the tendency and asks for the opposite. It opens like this:

```text
You tend to converge toward generic, "on distribution" outputs. In frontend design, this
creates what users call the "AI slop" aesthetic. Avoid this: make creative, distinctive
frontends that surprise and delight.
```